**Q: My thoughts come out in a jumble when I talk. Should I tidy them into an outline before dictating to a Claude whiteboard?**

There's no need, because Claude Whiteboards (in beta) takes a dictated brain dump. That could be a plan, a list of options, or a messy process. Claude does three things with what you say: it groups the ideas that are related, puts steps in order, and connects the ones that depend on each other.

For example, you could talk through the tasks for a product launch in whatever order they occur to you, and Claude would sequence them and link the dependent ones on the board. Typing and sketching are also available if you'd rather not speak.